# Configuration review: a gRPC telemetry setup for Claude Desktop on 3P

**Proposed change.** Export telemetry from Claude Desktop on third-party (3P) to our OpenTelemetry collector, for a fleet that includes Windows devices:

```json
{
  "otlpEndpoint": "https://otel-collector.example.com:4317",
  "otlpProtocol": "grpc",
  "otlpTracesEnabled": true
}
```

**Comment 1: Code sessions are fine.** They honor `otlpProtocol` as written, so they will speak gRPC to the OTLP/gRPC receiver on port 4317.

**Comment 2: the app's own events will be missing.** The `claude-desktop` stream ignores this key and uses `http/json`. When the app substitutes a protocol, it doesn't substitute the endpoint, so these HTTP requests go to the gRPC receiver's address and never reach the collector.

**Comment 3: Claude tab data will be partial.** On Windows, these sessions replace `grpc` with `http/protobuf`. Other platforms do the same as soon as the Claude Code engine receives an HTTP proxy. The OS proxy settings, a pinned proxy, and `HTTPS_PROXY` or `HTTP_PROXY` in a Claude Code settings file all count. Each affected device loses its Claude tab stream.

**Comment 4: traces share the problem.** This beta signal travels over the same endpoint and protocol as logs and metrics and follows the same gRPC fallbacks.

**Comment 5: expect metadata-only spans.** There is no `otlpContentCapture` array here. Spans draw on the same content categories as events, so they will show timing, tool names, durations, and token counts, with no content. Confirm that this is intended.

**Requested revision.** Point the export at the OTLP/HTTP receiver:

```json
{
  "otlpEndpoint": "https://otel-collector.example.com:4318",
  "otlpProtocol": "http/protobuf",
  "otlpTracesEnabled": true
}
```